Forty analysts at an asset manager are about to start using Claude for modeling work, and Elena, who runs staff training, has been asked to prepare them. She has never built a financial model with an AI tool, and her draft slides are mostly guesses about what good practice looks like.

Elena's gap is addressed by Claude for Financial Services, which includes expert implementation support. That support is delivered in three forms: tailored onboarding, training, and best practices. These correspond to what she was trying to assemble alone, namely a start suited to her firm, instruction for the analysts, and guidance on working well. The support is one part of the offering, which also includes financial data connections and specialized Skills for institutional-grade analysis and frameworks, such as those for financial analysis or valuation.